Teachers at a language school have a habit for saving old conversations from automatic cleanup: every few weeks they rename or pin them. Their IT coordinator is about to roll out a Claude Desktop update and assumes the trick will keep working.

It stopped working in Claude Desktop v6.28899.2 (2026-11-19). For `chatSessionRetentionDays` and `coworkSessionRetentionDays`, the keys that set retention periods for Chat and Cowork sessions, these actions no longer counted as activity: turning a connector or tool on or off, renaming, pinning, and moving to a project. Soon after updating, the app can permanently delete sessions that were kept that way.

To keep those sessions, the coordinator has to act before updating. All three retention periods need to be set to 3650 days, and the change must be made in the configuration that sets them. Doing this after the update may be too late, because the deletion is permanent.